**What is Mint Security's role with Claude?**

*I'm new to AI security, and a colleague mentioned Mint when we discussed controlling how our teams use Claude. What does it actually do?*

Mint Security provides contextual runtime security for AI agents. For Claude, it connects through the Claude Compliance API, which is available to Claude Enterprise plans and Claude Platform customers and lets outside security tools monitor Claude activity. Mint uses that API to apply organization-specific visibility, context, and policy controls to how teams use Claude. If you're on Claude Enterprise, ask your Primary Owner to enable the Compliance API, since no other role can. Then create an access key and connect it by following the Mint Security setup guide.